Upload, Allowlist, Block all and Device keys are the four controls that Team and Enterprise organizations have over desktop extensions, the local MCP servers that members install in Claude Desktop. Upload lets members install the organization's own extension from the directory in Claude Desktop. Allowlist lets members install the extensions on the organization's list. Block all, a beta for Enterprise plans, stops extensions from working for accounts in the organization. Device keys apply to a computer. The four can be combined, and each has limits.